**Saved file IDs from a chat that's already gone: still usable?**

*Last week I noted the `claude_file_` IDs of some files Claude gave a user, and the chat has since been deleted. Can the Compliance API still delete them? One also appears in another project.*

Yes. Delete file accepts the ID of a file that Claude gave a user either before or after the chat is deleted. Be careful with the shared one: the endpoint deletes the file even if another chat or project uses it, and a successful delete is permanent.

Some of your IDs may return 404, which is the response for a file that is already deleted. In the unified Claude experience, almost all such files go with the chat. You need a Claude Enterprise Compliance Access Key with `delete:compliance_user_data`.